**When Anthropic-held retention is difficult for an organization**

Some organizations have privacy or regulatory obligations that make it hard to let Anthropic hold retained data. This matters for Claude Fable 5.2, Claude Fable 5.1, and Claude Fable 5, because these are Covered Models (Claude models that carry extra safeguards) and their standard policies include a 30-day minimum retention of prompts and completions by default. Anthropic's offering for organizations in this position is named Enterprise Frontier Safeguards, abbreviated EFS, and its phased rollout starts in Fall 2026.